Halfway through planning a Claude feature for a ski-resort booking app, a developer tells her manager that the team must decide "whether Microsoft or Anthropic runs the model." The app already lives on Azure, and she has heard that there are two ways to set Claude up there.

There are two ways, but the choice is about location rather than operator. Claude in Microsoft Foundry, which offers Claude models through Azure-native endpoints and authentication, has two hosting options: Hosted on Azure and Hosted on Anthropic. Anthropic operates the inference service in both. With Hosted on Azure, that service runs on Azure infrastructure. With Hosted on Anthropic, it runs on Anthropic infrastructure.

She makes the selection when she configures the deployment, which is the model instance that her app calls through the API.